# Troubleshooting: manual Claude Code GitHub Action setup with a subscription token

**Situation.** You configured the Claude Code GitHub Action without `/install-github-app`, chose to authenticate with your Claude subscription, and tagged `@claude` in an issue or pull request comment as a test. The test did not work. Go through these checks.

**Check that all three setup steps are done.** Manual setup consists of installing the Claude GitHub App (github.com/apps/claude) to the repository, adding an authentication secret, and copying a workflow file into `.github/workflows/`.

**Check the token.** The `CLAUDE_CODE_OAUTH_TOKEN` secret holds an OAuth token that authenticates with a Claude subscription. It is available on Pro, Max, Ultra, Team, and Enterprise plans. You create it on your own machine by running `claude setup-token`, then save it as the repository secret.

**Check which input the workflow uses.** The action has a separate input for each kind of credential. An API key goes to `anthropic_api_key`, and an OAuth token goes to `claude_code_oauth_token`. The ready-made workflow, `examples/claude.yml` in the `anthropics/claude-code-action` repository, responds to `@claude` mentions in issues and pull requests, but as committed it authenticates with the `ANTHROPIC_API_KEY` secret. A repository that has only the OAuth token needs an edit. Open your copy of the file, find the `anthropic_api_key` line, and change it to:

```yaml
claude_code_oauth_token: ${{ secrets.CLAUDE_CODE_OAUTH_TOKEN }}
```

Both halves of the line change: the input name on the left and the secret name on the right.

**Retest.** Commit the edited workflow and tag `@claude` in a new issue or pull request comment.